**When a simple retrieval pipeline falls short in practice**

A real-world application that chunks a document, embeds and stores the chunks as numerical vectors, embeds the user's question and searches for the nearest matches may run into cases where the approach does not behave as expected. Such a pipeline can need refining. This caveat applies to the basic five-step retrieval-augmented generation (RAG) implementation in Claude Academy's course "Claude with Google Cloud's Vertex AI", which handles the core RAG workflow and can still be improved.